**New to all this. Does the Form Design & Copy plugin help with Poptin embedded forms, and do I have to use that part?**

It does help with them, and you don't have to use that part. Automations.app's listing for Form Design & Copy in the Claude plugin marketplace says: "Includes optional Poptin embedded-form guidance." So the plugin offers guidance on Poptin embedded forms for those who want it, and anyone else can skip it. That guidance sits alongside the plugin's main work, which is designing website forms and writing conversion-focused form copy, starting from your website URL and an optional brand kit.